**A Claude Code settings value beaten from outside the files**

A key can be correct in every settings file and still lose, because for certain keys Claude Code lets a flag or an environment variable win. There is no general ranking for this; each key has its own rule. Removing the flag or unsetting the variable is the step to try, with results that vary by key. For `model`, the shell variable `ANTHROPIC_MODEL` takes priority over the setting, and `--model` takes priority over the two of them for that session.